Company and contact data reaches Anthropic's knowledge-work-plugins sales plugin through data enrichment connectors such as Clay, ZoomInfo, Apollo, Lusha and Crunchbase. Transcripts and call history arrive through call recorder connectors, with Gong, Fireflies, Zoom and Otter.ai given as examples. Anyone who wants to check which servers are included with the plugin, and what other options work, is pointed by the README to a file named CONNECTORS.md.